**Q: Before I add TextToQuant to Claude, let me confirm: it won't place real trades, and usage comes out of my TextToQuant account?**

Correct on both points. The TextToQuant listing in the Claude marketplace says: "Research and education only: nothing is traded and nothing is sold inside Claude." The plugin tests strategies written in plain English on real market data and returns graded reports, without trading. On cost, the listing says that runs bill from the same plan and credits as your TextToQuant account, so a backtest started from Claude draws on that plan and those credits.